An IT support technician named Marco looks after the laptops of forty engineers. They have asked to connect their AI tools to the company's OpenText delivery product, and Marco wants to know whether he will have to install and maintain a helper program on every machine.

According to its Claude marketplace listing, the OpenText SDP plugin needs no such helper. The listing calls it "the official Model Context Protocol server for OpenText delivery products." Model Context Protocol is abbreviated MCP, and this MCP server is what links the AI tools to the OpenText product.

The reason Marco has no helper to look after is where the server lives. The listing says it is "embedded directly inside the product, with no local proxy or additional process required." The server is part of the OpenText product itself, so the connection doesn't depend on a proxy running locally or on a separate process.